**New to this. What roles exist in Claude Enterprise, and is there a fixed list of what each one can do that I can paste into our runbook?**

Claude Enterprise has four built-in roles: Primary Owner, Owner, Admin and User. Your organization can also define custom roles. Every member holds a role, either built-in or custom, and roles gate every action in organization settings, so a person's role decides whether they can carry out a given change.

Be careful about pasting in a fixed list. The exact capabilities attached to each built-in role shift as the product evolves. The Roles and permissions help article carries the current capability matrix, so point your runbook at that article.